After a version bump, Aiko's Model Context Protocol (MCP) client gets `400 Bad Request` on every call. She had changed the version string in her HTTP settings but left the old one in the code that assembles the JSON body.

On the Streamable HTTP transport, revision 2026-07-28, the version is stated in two places that MUST agree: the `MCP-Protocol-Version` header and the `io.modelcontextprotocol/protocolVersion` field in the body's `_meta`. When they differ, the server MUST reject the request with `400 Bad Request` and a `HeaderMismatch` JSON-RPC error. Reading the error body would have shown her the cause.

She sets the header:

```http
MCP-Protocol-Version: 2026-07-28
```

Then she puts the same value in `_meta`, inside `params` (other `_meta` fields omitted here):

```json
"_meta": {
  "io.modelcontextprotocol/protocolVersion": "2026-07-28"
}
```